Unit price falls as volume rises because setup cost is amortized across the quantity, which is why a quantity range or a set of price breaks in a quote request must never be averaged. A second concern is trust: an estimator unable to trace one number will re-derive every number, so each extracted field has to name the file and page it came from. Both rules, with these reasons, appear in customer-inquiry-intake, a skill in the Claude for Manufacturing plugin.